**Troubleshooting: one version variable applied to every Claude family**

*Symptom.* A deploy script for a Claude API application builds its model IDs from a shared version. After the version is raised, the Opus and Sonnet calls succeed and the Haiku calls return an API error.

```python
VERSION = "5-6"
MODELS = {f: f"claude-{f}-{VERSION}" for f in ("opus", "sonnet", "haiku")}
```

*Cause.* The Python code assumes that the families advance together. They do not. Among current models, version 5.6 exists only as `claude-opus-5-6` and `claude-sonnet-5-6`. The earlier setting of `5-5` worked because version 5.5 happens to exist in all three families: `claude-opus-5-5`, `claude-sonnet-5-5` and `claude-haiku-5-5`. Those five models are Active, each with a 1M-token context window and 128K max output. The string built for Haiku names no current model, and guessed or constructed IDs cause API errors.

*Fix.* Write each alias out in full. If the intent is to use the highest-numbered current model per family, the values are these:

```python
MODELS = {
    "opus": "claude-opus-5-6",
    "sonnet": "claude-sonnet-5-6",
    "haiku": "claude-haiku-5-5",
    "fable": "claude-fable-5-2",
}
```

The Mythos family tops out at Claude Mythos 5.2 (`claude-mythos-5-2`). It is left out of the map here because it is available to verified organizations only.

*A fix that will not work.* Adding a date to the failing string, or to the working ones, creates more constructed IDs. Seventeen of the 18 current models, including all four in the corrected map, have no dated full ID listed and are called by alias alone. Claude Haiku 4.5 is the remaining model.